**A Mac where new Claude windows fail after a midday install**

Around noon, Mei, a designer at an agency, finds that new Claude Desktop windows fail on her Mac and some features have stopped working, while the window she already had open is fine. Her IT team, which manages a third-party (3P) deployment and installs versions with its own tools, had just installed a new version while the app was running.

On macOS, new windows and some features may fail in that state until the app restarts. Mei fixes it by quitting and reopening Claude Desktop, or by clicking **Relaunch to update** in the sidebar where it shows, which requires `disableAutoUpdates` to be set. The IT team prevents the problem by installing while Claude Desktop isn't running. When that isn't possible, it has people quit and reopen, or click the prompt, soon after the install.